**A pairing conversation: "just clear it for now"**

Two engineers are looking at a Claude Managed Agents session whose budget, the hard cap on its spend at public list rates, is too low for the remaining work.

*Priya:* I'll clear the budget, let the job finish this stage, and put a cap back afterwards.

*Tom:* The second step will fail. An existing session budget accepts exactly two updates: a different cap, or removal with `budget: null`. Removal is one-way, and a removed budget can never be re-added to that session.

*Priya:* Then it would just be an uncapped session. Can't I give one of those a budget?

*Tom:* No. The `budget` field is create-only. Adding one to a session that was created without it returns a 400, so the decision to cap a session is made in the create call.

*Priya:* I'm sure I cleared a budget and restored it last week.

*Tom:* That was on a scheduled deployment. A deployment can carry a budget too, and it is copied onto each session that the deployment fires. Its update rules differ: it can be cleared and re-added. A session's own budget cannot.

*Priya:* So if this session should stay capped, I change the number.

*Tom:* Yes. The new cap may be higher or lower than the old one, provided it is strictly greater than the list cost already consumed.

*Priya:* And if a teammate removes it anyway, how would our stream consumer notice? Is there a flag for that?

*Tom:* There is no separate flag. The `session.updated` event carries `budget: null`, and that null value is the signal to watch for.